**What `prefix_diff.py` prints**

`prefix_diff.py` compares two Claude API requests from one conversation and reports what changed in content already sent. In a preserved-thinking migration, for models such as Claude Fable 5.2 where history edits invalidate later `thinking` blocks, it is run on each conversation's first-break pair, the two requests between which the first break occurs. It prints one attribution line per edit, for example:

```
system[0] changed at char 78
messages[0] (user) content[0] (text) changed
messages[2] (user) content[1] (text) removed
```